The `bash` tool's permission policy and the `allow_package_managers` flag are two controls against file theft by prompt injection in Claude Managed Agents (beta). Injected instructions can arrive in repository files, fetched web content, third-party tool output or other untrusted input, and they could use the sandbox's allowed hosts to copy files out. Setting the `bash` policy to `always_ask` or `auto` reduces that risk. For an environment that specifies no `packages`, keeping `allow_package_managers` at `false` and limiting `allowed_hosts` to the hosts the agent needs reduces it further.